Ingrid, a technical writer who scripts her own tools, shares three manuscript folders with a server through her Model Context Protocol (MCP) client. The long paths look nearly identical, and she keeps a sticky note to tell them apart.

Each shared location is a `Root`, which represents a directory or file that the server can operate on. Its `uri` is required. It also has an optional `name`, a human-readable identifier useful for display or for referencing the root elsewhere in the application, and an optional `_meta`. A label can replace the sticky note:

```json
{
  "uri": "file:///home/user/projects/myproject",
  "name": "My Project"
}
```

A `Root` can point at a single file as well as a folder. The type is deprecated as of MCP protocol version 2026-07-28 and remains in the specification for at least twelve months.